**Choosing between two vendors**

A request such as "Compare Vendor A vs Vendor B" asks for the candidates to be laid out next to each other. The matrix that results has seven points of comparison, running from pricing, features and integrations through security and support to contract terms and references. Producing it is what Claude is instructed to do for vendor comparisons by `/vendor-review`, a skill in the Operations plugin of Anthropic's anthropics/knowledge-work-plugins repository.